Arjun has his server running and his Zoom app configured, yet a test call comes and goes without any media reaching him. He had expected the stream to flow as soon as the app existed.

The RTMS quickstart in the Zoom plugin for Claude explains that Zoom Realtime Media Streams (RTMS) must be started for each meeting, webinar or session. The ways to start it vary by product:

- Meetings and webinars: the Zoom client, the REST API, the Zoom App SDK, or autostart in zoom.us settings. The webhook event is `meeting.rtms_started` or `webinar.rtms_started`.
- Video SDK sessions: the Video SDK client or the REST API. The event is `session.rtms_started`.
- Zoom Contact Center Voice: its own product-specific RTMS flow and events.

Since Arjun works with meetings and would prefer not to start RTMS by hand, he turns to the autostart setting.